Approval logic for Claude Managed Agents tool calls is the code that turns a paused call into an allow or deny answer, and the developer supplies it. It can take one of two forms: asking a person, or applying a rule that the developer defines. When no person is watching the run, it should deny. In a Java client, the outcome becomes `Result.ALLOW` or `Result.DENY` on the beta class `BetaManagedAgentsUserToolConfirmationEventParams`.